An organization's server-managed settings for Claude Code have a local copy, and Claude might try to edit it during a session. From October 30, 2026, in Claude Code 2.1.314, such an edit prompted the user first, matching the prompt that already guarded a user's personal settings files. The components that were changed to ask are Claude's file tools.